**True or false: five claims about Claude Models on Google Cloud (Anthropic managed)**

Claude Models on Google Cloud (Anthropic managed) is the Claude API, operated by Anthropic and reached through a Google Cloud project. Each claim below tests one detail of it.

**1. "Request bodies must be rewritten into a Google format."**
False. A body written for the Claude API works in the same form here. Streaming and responses also follow the Claude API, and so do the `anthropic-version` and `anthropic-beta` headers.

**2. "Then the URL is unchanged too."**
False. The URL is the part that differs. Requests go to the host `claude.googleapis.com`.

**3. "Traffic to `aiplatform.googleapis.com` shows that an app is on this platform."**
False. A host containing `aiplatform` identifies Google Vertex AI, a separate offering that Google operates. Client names divide the same way: `Vertex` (or `vertex` in Go) for Vertex AI, and `GoogleCloud` (or `googlecloud` in Go) for the Anthropic-managed platform. The bare phrase "Claude Models on Google Cloud" applies to both, so it proves nothing by itself.

**4. "`claude-opus-5-6` is a complete model ID on this platform."**
True. Model IDs are shared with the Claude API, and `claude-sonnet-5-6` is another example. They take neither a prefix nor an `@` date separator.

**5. "An existing Google Cloud project is enough to begin."**
False. Three things come first: an Anthropic organization, a subscription in Google Cloud Marketplace, and two services that have to be enabled.